A product development lead describes a modest-sounding study: vary five dimensions of a gearbox cover and try five values of each. He expects a few dozen models at most.

Multiplied out, five parameters at five values each is 3,125 combinations. This gap between how a plan sounds and what it produces is why the design-space-explore skill in Anthropic's Claude for Manufacturing plugin tells Claude always to compute and show the actual variant count. A variant here is one CAD model generated from one set of parameter values. A plan that sounds reasonable in words can turn into an unreasonable number of variants once multiplied, and the engineer needs the number, not the description, to make the call. For the gearbox cover, the skill has Claude put 3,125 in front of the lead before generating anything.